**I assumed everything in Claude Managed Agents logs as a CloudTrail Data event. Why are vaults and webhooks different?**

They hold secrets. On Claude Platform on AWS, vaults contain credentials and webhooks have signing secrets, so these actions benefit from default-on audit logging. CloudTrail therefore classifies vault and webhook actions as Management events, its control-plane class. The remaining Claude Managed Agents actions are Data events, the class for high-volume, data-plane operations.

Five other action groups are Management events for a different reason, namely that they are organization-scoped control-plane operations:

- workspace
- external key
- telemetry destination
- compliance
- rate limit increase request

`CreateWorkspace`, `RegisterKey` and `ListComplianceActivities` are examples from those groups.